"Improving frontend design through Skills", published by Anthropic on November 12, 2025, argues against putting all frontend design guidance into a system prompt. If it lives there, every request carries that context, including requests to debug Python, analyze data or write emails. Anthropic says too many tokens in the context window can degrade performance, and it calls keeping the window's contents lean and focused extremely important for eliciting the best performance from the model.